`activity_types[]`, `actor_ids[]`, and `organization_ids[]` are the repeatable filters of the Activity Feed in Anthropic's Compliance API. They narrow results by activity type (hundreds exist), actor, and organization, and each is passed once per value. The dotted parameters `created_at.gte`, `created_at.gt`, `created_at.lte`, and `created_at.lt` set a time window.

```bash
curl --fail-with-body -sS -G \
  "https://api.anthropic.com/v1/compliance/activities" \
  --data-urlencode "activity_types[]=claude_file_uploaded" \
  --data-urlencode "activity_types[]=claude_chat_created" \
  --data-urlencode "created_at.gte=2026-04-01T00:00:00Z" \
  -H "x-api-key: $ANTHROPIC_COMPLIANCE_ACCESS_KEY" \
  -H "anthropic-version: 2026-10-21"
```